Every new analyst on Lena's team gets a wiki page of setup commands for connecting Claude Code to the internal metrics service, and half of them mistype something. She wants the connection to arrive with the team tooling that analysts already install.

A Claude Code plugin can bundle MCP (Model Context Protocol) servers, which give Claude tools and integrations. Lena defines hers under an `mcpServers` key, either in `.mcp.json` at the plugin root or inline in `plugin.json`:

```json
{
  "name": "my-plugin",
  "mcpServers": {
    "plugin-api": {
      "command": "${CLAUDE_PLUGIN_ROOT}/servers/api-server",
      "args": ["--port", "8080"]
    }
  }
}
```

`${CLAUDE_PLUGIN_ROOT}` resolves to the plugin's installation directory. Once an analyst enables the plugin, Claude Code starts its MCP servers automatically. Their tools are offered alongside those of any MCP servers that the analyst configured by hand.